**Keeping drafts on-brand without repeating the rules**

A marketing team that has Claude write drafts in Slack doesn't need to restate its tone and terminology preferences with each request. Once a rule is saved, for instance that "sign up" is the verb and "signup" is the noun, all later drafts in the same channel follow it. The Claude Tag feature that makes this work is channel memory, which a "remember for this channel" message to @Claude writes to. The rule's reach is the channel where it was saved.